**`is_error` in `run_task()`**

`"is_error": True` is the field that `run_task()`, the Python agent loop in the Claude Cookbook's Claude API latency guide, adds to a `tool_result` block to mark a failed tool call. The loop decides by inspecting the result text: the flag is merged in when the string starts with `"ERROR: "`, and any other result gets an empty dict merged instead.

```python
blocks = [
    {"type": "tool_result", "tool_use_id": b.id, "content": r}
    | ({"is_error": True} if r.startswith("ERROR: ") else {})
    for b, r in zip(uses, results, strict=True)
]
```